API keys, interactive OAuth login and Workload Identity Federation are the credential options for authenticating to Claude Platform. Workload Identity Federation is commonly shortened to WIF. The OAuth option is described as interactive, meaning that it is a login someone performs. Any one of the three is a credential option, so an API key is a choice among them and not the only route.